`claude_project_viewed` is a Claude Compliance API activity, listed by `GET /v1/compliance/activities`, that records that a Claude project was viewed. The `claude_project_id` field holds the tagged ID of the viewed project, such as "claude_proj_01HX...". A boolean named `preview_only` says whether only the project's summary metadata was viewed rather than the full project. That boolean is optional and nullable, so an activity can arrive without a true or false value for it.